An online bike shop is moving its customer-support bot over to Claude. The old codebase contains a utility that measures message length with the `tiktoken` library, and the developer plans to keep it since it already works and has tests.

The utility should be replaced. `tiktoken` is OpenAI's tokenizer, the component that splits text into tokens, and it should not be used to count Claude tokens. The accurate route on Claude Platform is the Claude API's `count_tokens` endpoint, `POST /v1/messages/count_tokens`. Rewritten with the Anthropic Python SDK, the utility becomes:

```python
from anthropic import Anthropic

client = Anthropic()

def count(text: str) -> int:
    return client.messages.count_tokens(
        model="claude-opus-5-6",
        messages=[{"role": "user", "content": text}],
    ).input_tokens
```

Since counts depend on the model, the bot passes whichever model ID it uses to answer customers, here `claude-opus-5-6`.